`ANTHROPIC_BASE_URL` is the environment variable that points the `ant` CLI at a self-hosted Claude Managed Agents server. After logging in with `cma-server-admin login`, a developer keeps one terminal for that server and sets the variable there to the URL that the login used:

```bash
export ANTHROPIC_BASE_URL=https://cma.example.com
```

Each newly opened terminal needs the same command again.